`OutputConfig.builder().effort(...)` carries the effort level, which governs thinking depth on Claude Opus 5.6, Claude Sonnet 5.6 and Claude Opus 5.5. Those models think on every request, and both a thinking budget and `ThinkingConfigDisabled` get a 400 from them. This Claude API Java SDK request leaves `.thinking(...)` out; adding `ThinkingConfigAdaptive` would be equivalent.

```java
MessageCreateParams params = MessageCreateParams.builder()
    .model("claude-opus-5-6")
    .maxTokens(16000L)
    .outputConfig(OutputConfig.builder()
        .effort(OutputConfig.Effort.LOW)
        .build())
    .addUserMessage("What is the capital of France?")
    .build();
```